The support-desk prompt-audit evaluation is an Anthropic benchmark, run in early August 2026 and reported on August 8, 2026. Its test set was 44 support tickets constructed by Anthropic and graded deterministically. Six system prompts were built from one clean prompt, each by adding a single pattern common in prompts written for Claude Opus 4.8 and Claude Sonnet 4.6. Results were averaged over the six prompts and 44 tickets for three cases: the older model, the newer model (Claude Opus 5 or Claude Sonnet 5) on the same prompt, and the newer model after the audit.